Token size is a trade-off in how text is split for language models such as Claude. The sentence "The tokenizer rocks." shows it with three different tokenizers. One token per character costs 20 tokens, which is slow and expensive to process. One token per word costs only 4, but the model must learn a huge vocabulary to know niche words like "tokenizer". One token per word or subword costs 5: `[The] [ token] [izer] [ rocks] [.]`.